**Watching Managed Agents usage without a polling loop**

*My dashboard re-fetches each Claude Managed Agents session every few seconds just to read token counts and cost. I assumed polling was the only option. Is it?*

Polling isn't required. Managed Agents (beta) sends a `session.usage` event containing the same cumulative snapshot that you would get by fetching the session. The event appears on the session stream and is also kept in the event history.

Inside the snapshot is the `usage` object: token counts, server tool use, active time and list cost. If the session has a budget (a spend cap), the snapshot includes `budget` as well; its amount is in cents, so `"500"` is $5. In the C# and Go SDKs, these fields are named `Usage` and `Budget`.